**Does a worker fall back to running without memory?**

*I figured that if credentials were incomplete, a self-hosted Claude Managed Agents worker would skip the memory stores and carry on. Mine failed the job instead. Bug?*

That's intended behavior in self-hosted sandboxes (beta). While memory support is enabled on the worker, a work item that arrives without a `secret` (`Secret` in C# and Go) fails if its session has memory stores attached. The worker doesn't run such a session without memory.

Check how the worker gets started. When your own code launches it, that code has to forward the work item's secret to the worker. Disabling memory support isn't a fix, because a session with attached stores would then run without them.